**Q: How do I record a reply from a third-party LLM in a Claude Opus 5.6 conversation without wrecking the thinking that's already there?**

Append it. A turn from another provider's model goes at the end of the history, written as `text` and `tool_use` content. Claude's earlier thinking stays valid.

On models with preserved thinking, such as Claude Opus 5.6, each thinking block is tied to the `system`, `tools`, and messages that came before it. A turn added at the end changes none of those. So don't strip the thinking blocks and don't rewrite earlier messages to make room for the outside turn. When Claude takes the next turn, send the whole conversation, including the other provider's turn.